Kwame manages social posts for a jazz venue and suspects two problems: long silences followed by bursts of posts, and no clear sense of which network brings results. Two read-only analysis agents in the audit of the Antwork plugin for Claude divide these questions, according to its marketplace listing. The `antwork-cadence` agent owns Cadence & Timing, which covers posting frequency, gaps and clustering, whether posts hit the preferred posting times, and the scheduling backlog. Kwame's silences and bursts are gaps and clustering. The `antwork-performance` agent owns Performance: engagement totals, trends over time, top and bottom posts, and which platforms convert. It is invoked by the `antwork-audit` skill, so Kwame reaches it by asking for an Antwork audit.